**Public review replies in the review-reputation skill**

Anthropic's Small Business plugin, kept in the GitHub repository anthropics/knowledge-work-plugins, includes a skill called review-reputation. One of its reference files, `small-business/skills/review-reputation/reference/gotchas.md`, catalogs common mistakes. Every entry has the same shape: a "Why it matters" explanation, then a bad approach set against a good one. Several entries concern what a business says in public when it answers a review.

The starting point is permanence. According to the gotchas file, a review response is public, carries the owner's name, stays up for good, and is read by every future customer who comes across the review. A response posted without the owner's approval cannot be undone on a later run.

That readership also shapes the tone. The file says the audience for a reply is not the reviewer but the next customer, who reads the exchange to judge how the business behaves when provoked. A rebuttal can be correct and well evidenced and still lose that reader. The file's bad example reads: "Our records show the technician arrived within the scheduled window and our policy clearly states parts orders take 5-7 business days." The skill directs Claude to a narrower reply that corrects one factual point, offers a real contact route, and stops, all in under 60 words.

Some reviews break the platform's own rules. For those, the skill has Claude explain the removal path to the owner honestly. That explanation includes the fact that most removal requests are declined, and Claude is not to promise that the review will come down.